**Everyone on our team keeps a personal copy of CLAUDE.md on their own laptop. That's how it's meant to be used, isn't it?**

That isn't what Anthropic's AI-native SDLC playbook recommends. It says to check CLAUDE.md, the context file Claude reads at the start of each session, into git at the root of the repo. The whole team then shares a single version, and edits to it go through review the way code does. There is a governance reason as well: once the file is under version control, the instructions the agent works to can be reviewed and audited. Git history logs every change, and code owners approve those changes during PR review.